**Declining to run tool calls from a truncated response**

Tool calls that arrive in a cut-off response are answered but never executed by the orchestrator in Anthropic's orchestration-mode example for the Claude API (Python SDK, `claude-opus-5-6`), an agent that can dispatch parallel subagents and bash commands. Every `tool_use` block in that response receives an error result explaining that it was skipped, and the main loop then makes its next request instead of ending the turn. The condition that triggers this is `stop_reason` equal to `max_tokens`, and the result sent for each block has these values:

```python
{
    "type": "tool_result",
    "tool_use_id": block.id,
    "content": "cut off at max_tokens, so not run",
    "is_error": True,
}
```